The deck-refresh skill is part of the pitch-agent plugin in Anthropic's anthropics/financial-services repository on GitHub. It updates an existing presentation with new numbers, covering quarterly refreshes, earnings updates, comp rolls and rebased market data, and it does so without rebuilding the deck. Its description lists the kinds of requests it is meant for, among them "update the deck with Q4 numbers", "refresh the comps", "roll this forward" and "swap in the new earnings". More generally, it applies to any request to swap figures across a deck that already exists.